A medical director at a health plan wants help with the stream of requests from providers asking for approval of procedures before they happen. Each one arrives with clinical paperwork that someone has to read against the plan's coverage rules.

Anthropic's GitHub repository anthropics/healthcare includes a Claude Code skill for this work, the Prior Authorization Review Skill, named `prior-auth-review-skill` and kept in `plugins/healthcare/skills/prior-auth`. It automates the payer's review of prior authorization (PA) requests. It processes the clinical documentation, validates medical necessity against coverage policies and generates authorization decisions with supporting rationale.

The director would still need reviewers. The skill's README says that it produces draft recommendations only, that appropriate professionals must review and confirm each one before it becomes final, and that the payer organization remains fully responsible for all final authorization decisions.